**How to choose and test a first Claude Code automation**

These steps follow the advice of Anthropic field marketer Adam Ward, published August 24, 2026. Ward used Claude Code to replace the sales-update slides he once assembled on Sunday evenings with a personalized Monday digest for sales reps.

1. **List the repetitive work you do by hand.** Ward acknowledges that getting started can be hard when there is so much noise about what people are doing with AI. His answer is to begin small, with a job that you already perform manually.

2. **Select the task that takes the most hands-on time.** Ask Claude to rebuild that one. Because you have produced the result yourself, you already know what a good version looks like, and that knowledge lets you judge the output.

3. **Break it down if it still feels too big.** For this case Ward recommends treating Claude as a thought partner and working with it to divide the problem into steps.

4. **Check whether other people receive the result.** If the output is something you share, Ward says to route the early runs to yourself first. The purpose is to catch the errors before anyone else does.

The conditions matter in the last two steps. Step 3 applies when the chosen problem remains daunting after you have picked it, and step 4 applies when the output has readers beyond you. A weekly digest for sales reps is an output of that shared kind.